Board meetings at a housing cooperative run long, and the secretary wants a running recap every few minutes so latecomers can catch up. Her nephew, who codes, looks for a pattern that does this on a timer.

The OpenAI/GPT summarization example in the partner-built Zoom plugin's RTMS skill uses `setInterval` at `5 * 60 * 1000` ms, which is every 5 minutes. It skips the call when no transcript segments have been collected, and otherwise sends the full transcript to `gpt-4`:

```javascript
summaryInterval = setInterval(async () => {
  if (transcripts.length === 0) return;

  const fullTranscript = transcripts
    .map(t => `${t.speaker}: ${t.text}`)
    .join('\n');

  const summary = await openai.chat.completions.create({
    model: "gpt-4",
    messages: [
      {
        role: "system",
        content: "Summarize this meeting transcript. Include key points, decisions, and action items."
      },
      { role: "user", content: fullTranscript }
    ]
  });
}, 5 * 60 * 1000);
```

The `transcripts` array is filled by the RTMS client's `onTranscriptData` callback.